**Older files under `review-responses/` have disappeared. Did Anthropic clean them up?**

*Nobody on my team deleted anything, and I thought our own responses were permanent.*

No Anthropic role can delete files under `review-responses/`, so look at the bucket's lifecycle rules. On Claude Platform, the setup file for Enterprise Frontier Safeguards (EFS, beta) customer-owned storage includes lifecycle rules that expire files after the number of days set for each kind.

Those rules cover your team's responses as well as what Anthropic writes: Transcripts under `transcripts/` and Safety Case files under `review-cases/`, `review-summaries/` and `review-notices/`. None of these files stays in the bucket indefinitely.